A parser tested only against session listings can break when it's pointed at agents or environments in Claude Managed Agents (beta). The sessions endpoint, `GET /v1/sessions`, supports backward pagination and reports `null` for the previous-page cursor on its first page. Every other list endpoint currently has no backward pagination and leaves that field out of the response entirely. The field in question is `prev_page`, and a presence check tells the cases apart. This Python example assumes `body` is the decoded JSON response:

```python
supports_backward = "prev_page" in body
```